**Building a page that shows deployment run history**

A status page that shows deployment runs on Claude Models on Google Cloud (Anthropic managed) calls `GET /v1/deployment_runs` for the collection and `GET /v1/deployment_runs/{deployment_run_id}` for one run. It might seem that `deployments.list` covers the first call, but that permission authorizes only `GET /v1/deployments`. Both run routes, plus fetching one deployment by its ID, require `deployments.get`. Because `roles/claude.viewer` contains it, the read-only role is enough for such a page.